Jonas builds hobby games in Hamburg using Claude Code on his Claude Pro account. Reading that Anthropic's partners may process data in other countries, he asked what holds those partner companies to proper standards once his data leaves Europe.

One answer is Standard Contractual Clauses, or SCCs. Anthropic has legal agreements with its partners that include SCCs, and their purpose is to ensure that the appropriate data protection standards are in place. SCCs are one of two ways Anthropic protects data transferred outside the EEA or the UK; the other is adequacy decisions, which concern countries recognized by the European Commission. This protection covers consumer products such as Claude Free, Pro and Max, and Claude Code used from those accounts, so it includes Jonas's projects.